# Code review: an MCP server's tool listing

The server under review targets Model Context Protocol (MCP) version 2026-07-28. It declares the capabilities below. According to its author, it adds extra tools to a connection's list after the first `tools/call` on that connection, hides some tools from callers whose granted scopes don't permit them, and returns tools in no fixed order.

```json
{
  "capabilities": {}
}
```

**Blocking: the capability is missing.** Any server that supports tools MUST declare `tools`. Replace the declaration with the following, where `listChanged` states whether the server will send notifications when its available tools change:

```json
{
  "capabilities": {
    "tools": {
      "listChanged": true
    }
  }
}
```

Having declared `tools`, the server MUST answer `tools/list` with the set of tools currently available to the requesting client.

**Blocking: tools are unlocked per connection.** The set MAY be empty and MAY change over time, but it MUST NOT vary per-connection or as a side effect of other requests on the connection. Growing the list after a `tools/call` on one connection is exactly such a side effect, so remove that logic.

**Approved: filtering by scope.** Returning only the tools that the caller's granted scopes permit is allowed. The set MAY vary with the authorization presented on the request, since credentials count as per-request input rather than connection state.

**Recommended: fix the ordering.** Servers SHOULD return tools deterministically, meaning the same order across requests while the underlying set is unchanged. A stable order lets clients cache the list reliably, and it raises LLM prompt cache hit rates when the tools are placed in model context.